Who should receive Claude Code hooks or a status line decides where an administrator edits the JSON in the Enterprise Admin Console. To reach just one group, the settings go in the **Claude Code** section of that group's policy, found under **Organization settings > People > Permission policies**. To reach every developer, they go under **Organization settings > Products > Claude Code**. After adding `hooks` or `statusLine` (Claude Code 2.1.336 or later), the administrator clicks **Save changes**.